**Reading Managed Agents deployments with Terraform**

The Anthropic Terraform provider, installed from the source address `anthropics/anthropic`, manages an Anthropic organization and its Claude Managed Agents resources as code. It is a public beta, and Anthropic warns that breaking changes may require updates to a configuration. One of its data sources, `anthropic_beta_deployments`, lists Claude Managed Agents deployments. The results arrive in `items`, a read-only attributes list with one entry per deployment.

No argument is required. The seven optional arguments are `agent_id`, `betas`, `created_at_gte`, `created_at_lte`, `include_archived`, `max_items` and `status`, so an empty block is enough:

```hcl
data "anthropic_beta_deployments" "all" {}
```

That block leaves `max_items` unset, which means that all items are fetched. Setting `max_items` to 0 has the same effect. The argument is a Number, and it sets the maximum number of items to fetch.

Every entry in `items` carries seventeen read-only attributes: `agent`, `archived_at`, `async_tools`, `budget`, `created_at`, `description`, `environment_id`, `id`, `initial_events`, `metadata`, `name`, `paused_reason`, `resources`, `schedule`, `status`, `updated_at` and `vault_ids`.

Two of these say what runs and where it runs. The `agent` attribute is a reference to the agent that the deployment runs, resolved to a concrete version. It holds an `id`, which is a String, and a `version`, which is a Number. The `environment_id` attribute is the ID of the environment in which the deployment's sessions run.